**Finding earlier deals with the same counterparty**

Checking whether a company has signed with a counterparty before, filling a renewal register in bulk, and creating records that carry the review memo as an attachment all depend on one condition: a connected CLM, meaning a contract lifecycle management system. When that connection exists, these three functions become available in the Commercial Counsel plugin, the `commercial-legal` plugin for in-house commercial contracts workflows in Anthropic's claude-for-legal GitHub repository.